Loss of use, data or profits, business interruption, and procurement of substitute goods or services are examples of damages for which a copyright holder or contributor accepts no liability, even when advised that such damage was possible. The exclusion spans direct, indirect, incidental, special, exemplary and consequential damages arising from using the software. It accompanies an "as is" provision disclaiming express and implied warranties, among them merchantability and fitness for a particular purpose. These terms belong to the BSD 2-Clause License, as printed in the third-party notices of anthropics/skills.